**SessionStart hook gets cancelled in my cloud session. What's the limit, and can I change it?**

In a cloud session in an Anthropic-hosted environment, Claude Code cancels a SessionStart hook of the `command` type after 600 seconds. To use a different limit, set `timeout` on the hook entry. Its value is in seconds, unlike the Bash timeout variables `BASH_DEFAULT_TIMEOUT_MS` and `BASH_MAX_TIMEOUT_MS`, which take milliseconds. A hook that needs 15 minutes would get a `timeout` of 900.

One exception applies: Claude Code doesn't enforce the timeout on a hook that you run with `async: true`. If your hook is being cut off at the ten-minute mark, it is hitting the 600-second default.